`readFile(path, options?)` is a `Query` method in the TypeScript Agent SDK, available from v0.2.121, that reads a file from the session's filesystem. Claude Code resolves the path against `cwd`. The `maxBytes` option changes the read cap, which defaults to 1 MB and has a ceiling of 10 MB, while `encoding: 'base64'` is for binary files such as images. The promise resolves with an `SDKControlReadFileResponse`, or with `null` on permission denial, a missing file or a transport error.

```typescript
readFile(
  path: string,
  options?: { maxBytes?: number; encoding?: 'utf-8' | 'base64' }
): Promise<SDKControlReadFileResponse | null>;
```